On Claude Enterprise, narrowing a usage or cost query to one workspace, API key or service tier returns no matches and no error. Filters on `workspace_id`, `api_key_id` and `service_tier` match nothing for that organization type in the beta Usage and Cost Analytics API. For any organization, an unknown ID or a misspelled `models[]` value fails just as quietly. Every filter is accepted by both `/v1/organizations/analytics/usage` and `/v1/organizations/analytics/cost`, so check the values on either endpoint when a result is unexpectedly empty.